**Ten people, one departmental budget**

Olu manages a ten-person data team with $1,000 a month to share. He asked the admin to put a $1,000 monthly cap on the team's group in the Claude apps gateway, and the team's combined spend still went well past that figure.

A group or organization cap in the Claude apps gateway is a per-seat default that each member inherits. Olu's cap therefore gave each of the ten people their own $1,000 ceiling instead of one shared amount.

To give a whole group a single monthly budget, the admin should set a pooled budget. Pooled budgets require v2.1.316 or later on each gateway replica, so every running copy of the gateway must be on that version or newer. A regular group cap remains the right choice when the goal is the same ceiling for each individual member.